**The `agent_joined` and `agent_left` events**

`agent_joined` and `agent_left` are Zoom Cobrowse SDK session events handled in the Form Completion Assistant quick start, part of the Zoom plugin in Anthropic's knowledge-work-plugins repository. Each handler does two things: it shows the customer a banner saying that the agent is helping or has left, and it tracks the start or end of form assistance.

```javascript
session.on("agent_joined", () => {
  showBanner("Support agent is now helping you");
  trackEvent("form_assistance_started");
});

session.on("agent_left", () => {
  showBanner("Support agent has left");
  trackEvent("form_assistance_ended");
});
```